**Q: I ran `claude --resume` to pick up the task I started on claude.ai/code, and it isn't in the list. Did I lose it?**

Its absence from that list is expected. `--resume` reopens conversations from this machine's local history and doesn't list cloud sessions. To continue a Claude Code cloud session in your terminal, use `--teleport`:

```bash
claude --teleport
claude --teleport <session-id>
```

The first form opens an interactive session picker, and the second resumes a specific session directly. Run either from a checkout of the session's repository (not a fork), with your changes committed or ready to stash, while signed in to the same claude.ai account that the cloud session used.